**Which beta header turns on system messages in the middle of a Claude API conversation? My coding agent has to be told "the main branch is frozen" at turn 40.**

None is required. Leave the system prompt exactly as it was and add a `{"role": "system", ...}` entry carrying the new instruction to `messages[]`. The cached prefix stays intact, whereas rewriting the system prompt at turn 40 would invalidate the prompt cache.

The real constraint is the model: only Claude models that support mid-conversation system messages accept this pattern. If yours doesn't, wrap the branch-freeze instruction in a `<system-reminder>` text block and place that block in the user turn, again without touching the system prompt.